The Console's Usage page gained rate limit charts on September 5, 2025. These charts covered two measurements for Claude API customers, each shown over time: API rate limit usage and caching rates. A developer checking how a new workload affected rate limit usage across several days could look at the charts on the Usage page of the Console.